Festival Wi-Fi cuts out while a PHP stage-scheduling agent on `claude-opus-4-8` is streaming. What arrived is a paragraph of text followed by a request to move a band's slot, and the developer has to decide whether to act on it.

With message threads (beta), the SDK thread helper keeps the finished blocks and any text received, and its next turn sends the full conversation in a new create request. If the kept part ends in tool calls, the next message should normally answer them.

The answer changes when the request used a strict tool or a JSON output format. Those calls must not be run, and the thread must not be continued. Take `$thread->params()`, and if it ends with that `assistant` message, remove it from `messages`. Then create a new thread that leaves out the response and ends with your last message.